**My Claude Code mod returns a value from its `settings.read` hook, but nothing sticks. The debug log says `settings.read: refused to the engine`. What does that mean?**

That line means Claude Code itself asked for settings and the request was refused. When that happens, Claude Code discards the value from every mod's `settings.read` hook, including hooks that had nothing to do with the refusal, and the settings' own values stand. Your hook may be correct and still have no effect, because the refusal can come from your mod or from another one. If a hook refused with `{ deny: reason }`, the log line includes its reason in parentheses, which is the first clue to who refused.